A Claude Cowork plugin can be offered to colleagues while leaving the decision to each person. The plugin, a bundle of skills, is listed in the company Directory, where anyone who wants it can install it. The owner of the organization's private marketplace, the catalog of plugins the company has approved, gets this behavior by choosing "Available to install" when publishing.